**An import rule that keeps the Anthropic TypeScript SDK's platform packages building**

The platform packages of the Anthropic TypeScript SDK fail to build when one shared directory imports from `src/lib/` or `src/resources/`. The cause is a symlink. In anthropics/anthropic-sdk-typescript, each `packages/*/src/internal` links back to that directory at the repository root. Its `utils/` folder contains four hand-written primitives, `abort`, `promise`, `async-queue` and `backoff`. The directory under this import restriction is `src/internal/`.